**An append-only path for compaction that retains turns**

On Claude models with preserved thinking, such as Claude Mythos 5.2, thinking blocks are checked against the history that produced them, so client-side keep-tail and background compaction break the turns they retain. A team that wants an append-only version of either scheme can first run its current scheme on frozen eval inputs with `drop_block`, which drops failing blocks. That run supplies the baseline. The team then measures the append-only form the same way and compares the two results. On-demand compaction supplies that form on the Claude API, and its beta name is `compact-2026-09-04`.